**Forum thread: "My handler sees the thinking block start, then prints nothing" (Claude Sonnet 5.6, Python SDK)**

*Question.* I stream from Claude Sonnet 5.6 with `client.messages.stream()`. I never set `thinking`, yet a `content_block_start` event shows up with `event.content_block.type == "thinking"`. My loop prints a header for it and no text follows. Is my parsing wrong?

```python
for event in stream:
    if event.type == "content_block_start":
        if event.content_block.type == "thinking":
            print("\n[Thinking...]")
    elif event.type == "content_block_delta":
        if event.delta.type == "thinking_delta":
            print(event.delta.thinking, end="", flush=True)
```

*Accepted answer.* The parsing is right. A thinking block opens with that start event, and its content travels in `content_block_delta` events of delta type `"thinking_delta"`, readable at `event.delta.thinking`.

You get a thinking block without asking for one because Sonnet 5+ and Opus 5+ run adaptive thinking by default. Passing `thinking: {type: "adaptive"}` and leaving the parameter out are two routes to the same mode on those models.

The missing text comes from a second field, `display`, inside the `thinking` parameter. Its default is omitted on Sonnet 5+, and also on Opus 4.7+, Fable 5/5.1/5.2 and Mythos 5/5.1/5.2. Omitted means empty thinking text. Add this argument to your `messages.stream()` call to opt in to a summary:

```python
thinking={"type": "adaptive", "display": "summarized"},
```

*Follow-up from the asker.* That produced text, but it lands after a pause and not while the model is thinking.

*Reply.* That timing is expected on your model. Claude Sonnet 5.6 and Claude Opus 5.6 send a summary only when its thinking block finishes. Your `[Thinking...]` header prints at the start event, and the summary follows once that block is done.